A virtual environment under `~/.claude/security/` that contains the Claude Agent SDK is created by Claude Code's security-guidance plugin, the plugin that has Claude check its own code changes for vulnerabilities. The environment appears on the plugin's first run. Because the SDK is installed into it at that moment, the machine needs network access and a working `pip` for the setup to complete.